**Q: I remember needing 1024 tokens before prompt caching kicks in, and all the Opus models sharing one rate limit. Still true for Claude Opus 5?**

Both memories date from the Opus 4.x models. Claude Opus 5 has a 512-token prompt-cache minimum, down from 1024 on Claude Opus 4.8, so shorter prompts qualify for caching. It also has its own rate-limit bucket, separate from the combined Opus 4.x pool.

The remaining limits are simple. The context window is 1M tokens, which is both the default and the maximum, and max output is 128K tokens. One platform restriction to note: fast mode for Claude Opus 5 is available on the Claude API only.